**Q: We keep everything in Notion, and my partner prefers Canva. Can the month-end close go to one of those instead of an HTML page? What if the connection isn't set up?**

A: It can. The `month-end-prep` skill in Anthropic's Small Business plugin follows the owner's stored output preference, which can be docx, md, notion or canva. The same close content then arrives as a DOCX or markdown file, a Notion page or a Canva Doc. A Notion page is created through the connector at a named destination and never overwrites anything. A Canva Doc is a new design each run, named with the date, with tables turned into lists. If Notion or Canva is not connected, the skill falls back to the visual HTML artifact and says why. The packet's xlsx and PDF keep their formats.